**We've already decided on an LLM for support chat and are now comparing vendors. Under what circumstances does Anthropic say Claude is the fit?**

Anthropic's customer support agent guide lists three considerations for choosing Claude over other LLMs:

- **You prioritize natural, nuanced conversation.** Claude's language understanding allows for more natural, context-aware conversations.
- **You often receive complex and open-ended queries.** Claude can handle a wide range of topics without generating scripted responses or requiring extensive programming of permutations of user utterances, meaning the different ways people phrase a request.
- **You need scalable multilingual support.** Claude can converse in over 200 languages without separate chatbots or extensive translation processes for each supported language.

Compare these against your own ticket history and the languages your customers use.